Annotation, share and immersive are the custom UI features to verify first when testing an upgrade of the Zoom macOS Meeting SDK. This ordering is a recommendation listed among the compatibility practices of the macOS versioning and compatibility reference, part of the Zoom plugin for Claude that sits with the partner-built plugins in Anthropic's knowledge-work-plugins GitHub repository.